**Q: Can I give a Claude Files API upload a ten-minute lifetime, then extend it if the user keeps chatting?**

Neither part works. The upload parameter `expires_in_seconds` sets when a file expires, and it accepts a whole number of seconds from 3,600 (1 hour) to 7,776,000 (90 days). Ten minutes is 600 seconds, which falls below the minimum.

The clock starts at the upload, and the expiry can't be changed later, so extending it mid-conversation isn't possible. Choose a value at upload time that covers the whole period in which you expect to reference the file, because a Messages API request pointing at an expired file fails. You can also omit the expiry, and the file then persists until you delete it.